**Where fast-track criteria for an AI impact assessment come from**

No hardcoded, regime-specific framework decides whether an AI impact assessment runs on the fast or the full track. The team's practice profile supplies the tier definitions and fast-track criteria under two headings, `## Use case registry` and `## Governance tiers`, while Claude researches how each regime in the regulatory footprint classifies risk. The choice is made ahead of intake, as Step 1 of the `aia-generation` skill in the ai-governance-legal plugin of anthropics/claude-for-legal.